**`update` syntax across the Claude SDKs**

`thread.update(...)` sets new field values on the SDK helper for message threads, the beta Claude API feature that continues a server-stored conversation. The call itself contacts no server. Every turn sent afterward uses the new values. Once a response exists on the thread, `system`, `tools` and the fixed fields (those that must match the values stored with the thread) are out of reach: the helper refuses a `system` or `tools` change, and the API rejects a fixed field change.

```text
C#:      thread.Update(p => p with { ... })
Go:      thread.Params.MaxTokens = ...
Java:    thread.update(b -> ...)
PHP:     $thread->update([...])
Others:  thread.update(...)
```